A fitness startup streams live coaching through its own video app built on Zoom's Video SDK. Some members use capable laptops on strong connections, others have weak hardware or patchy networks, and the engineer does not want one default setting for everyone.

The Video Session Quality Predictor scenario, from the probe-sdk skill of the partner-built Zoom plugin in Anthropic's knowledge-work-plugins repository, addresses this by pairing Zoom Probe SDK results with the Video SDK session's user experience. Capability checks decide two things: the default video quality and the renderer path, meaning the way video is drawn. Network quality governs a fallback. When it is poor, the app switches to an audio-first profile. For the coaching app, a member on a bad connection would start with the coach's voice given priority over video.